**Same EFS profile steps on a cloud platform?**

*A colleague set up Enterprise Frontier Safeguards with one user profile for their entire app. We reach Claude through a cloud platform instead. I figured I'd copy their steps and create the profile today, since it's all the same Claude. Reasonable?*

Hold off on creating anything. The Enterprise Frontier Safeguards (EFS) path in which one user profile covers the whole application is for Claude Platform. If you're on a cloud platform, ask your account team before you create any user profiles. Claude Platform on AWS counts as a cloud platform here despite its name, so the same instruction applies to it. Your first step is that conversation with the account team, ahead of any profile creation.